A developer's release-notes bot is supposed to read a Git repository and summarize the changes. The session starts, her application logs show no failure, and yet the working directory holds no code. She runs her own workers in a custom image against a self-hosted Claude Managed Agents server.

The thing to check is how the worker starts. A worker launched without `cma-with-repositories`, the script that clones one session's repositories, runs the session with no repository, and the client gets no error about it.

She copies `image-build/with-repositories.sh` from the release archive to `/usr/local/bin/cma-with-repositories`, and `image-build/with-egress.sh` to `/usr/local/bin/cma-with-egress`. After making both executable, she starts the worker behind them:

```text
cma-with-egress cma-with-repositories ant beta:worker run ...
```

An image that runs the archive's `kubernetes/sandbox/worker.sh` gets this startup from that script.